Sixty eval questions exist for a Claude-powered camping-gear recommender: twenty to study and forty held back. Hoping to save time, the developer measures the untouched app on the twenty alone and files that number as the starting point.

That starting point is incomplete. In eval hill-climbing (`/claude-api hillclimb`), the baseline runs the unmodified app across the full eval set, covering both the train split (cases whose transcripts are read) and the test split (cases only scored). The final result is the test-set delta versus the starting point, so test cases need a starting score too. The run uses the chosen rep count, meaning the number of times each prompt is repeated. Its result is recorded in two places, `baseline/` and `_state.json`. If cost matters and the reps and split push the total above the agreed ceiling, the user hears about it before this run.